**My eval runner for a Claude app printed a sensible score on a test input. Good to launch the full set?**

Not on the score alone. Do a pilot first, on the full set if it's cheap or a handful of inputs if it isn't, then open the row the runner wrote. Every field that reporting needs should be present and non-trivial: `model`, `usage`, the trace file (the case's saved transcript), and whichever guardrail fields you chose to track. Anything missing or zero on the pilot row will be missing or zero on all N cases, and it usually can't be reconstructed after the full run. A plausible score with an empty `usage` field means the runner isn't ready. Fix it until one row is complete.